**What does a local session transcript actually contain?**

*Before I pick somewhere to store these exports: is it a cleaned-up chat log, or closer to raw data?*

Closer to raw. In the Claude Compliance API, `GET /v1/compliance/apps/sessions/local/{session_id}/messages` rebuilds the transcript from the Claude API calls captured during a session on a user's machine. You receive user prompts, assistant text, tool calls, and the text portions of tool results, all as they were sent apart from size truncation. Some content is left out, including thinking blocks and the system prompt.

No masking is applied to what is returned. A URL, credential, or piece of personal data that appeared in a prompt or a tool result stays in the transcript, so handle transcripts as sensitive. The endpoint is available only to Claude Enterprise organizations.